Before swapping her old laptop for a new one, Yuki, a marketing coordinator on a Claude Team plan, wants to know which of her past Claude tasks live on the machine she is handing back and which don't.

The answer depends on where each Claude Cowork session ran. On Team and Enterprise plans there are two places. Sessions in the cloud run on Anthropic's infrastructure, and their sessions and files are saved to the member's Claude account. Local sessions run on the user's computer, and Cowork stores their conversation history on that computer.

Yuki's cloud campaign work is therefore tied to her Claude account, while the history of anything she ran locally sits on the old laptop. She should look through those local conversations before returning it, since admins cannot centrally manage that data.